**Reading the agents and detecting the last page**

Code that consumes the Managed Agents beta's `GET /v1/agents` (List Agents) on the Claude API needs two things from each response: the agents themselves and a signal about whether more exist. The agents arrive as `BetaManagedAgentsAgent` objects inside the `data` array. The signal is `next_page`, which holds an opaque cursor while further results remain and null when they are exhausted. A final page, with its agent trimmed for brevity, looks like this:

```json
{
  "data": [
    {"name": "My First Agent", "type": "agent"}
  ],
  "next_page": null
}
```